A startup's chief technology officer is comparing model vendors and asks whether the people behind a model matter, or only the model's scores.

Intercom, whose AI support agent Fin is powered by Claude, found value in the people. In Anthropic's case study on Intercom, Pedro Tabacof, Staff Machine Learning Scientist at Intercom, said: "The partnership with Anthropic was excellent because we had very good solutions engineers who shared important expertise."

According to the case study, that collaboration helped Intercom optimize its implementation. It also unlocked new capabilities, and three are named: personalized answer length and tone, policy-aware responses, and sophisticated conversation analysis. The case study counts this strategic partnership as one of three reasons Intercom chose Claude, alongside superior performance and reliability at scale.